Giving the daily-brief agent its memory means stating three things for every memory store: where the store's YAML file is, whether the agent may only read it or also write to it, and what the agent should know about it. The quickstart in anthropics/claude-quickstarts, a Claude Managed Agents scheduled deployment, records these as `path`, `access` (`read_only` or `read_write`) and `instructions`. Its state store is one example:

```yaml
  - path: ./memory_store_state.yaml
    access: read_write
    instructions: Your state. Bookmarks, ledger, notes, proposals, and run records.
```

Entries of this shape go under the `resources` key of `deployment.md`.